**`client.beta.organization.users`: editing and removing members (Python)**

Besides listing members, the `users` resource of the Claude Admin API has two methods that act on a single member, identified by a `user_...` ID as the first argument. `update()` accepts a `role` keyword and changes that person's organization role. `remove()` needs only the ID and takes the person out of the organization.

```python
client.beta.organization.users.update("user_...", role="developer")
client.beta.organization.users.remove("user_...")
```

Both are present in Anthropic Python SDK releases from August 26, 2026 on.